**Does Anthropic's Founder's Playbook really argue that offering more integrations helps keep customers? That's how I remember it.**

You remember it correctly. In its Scale stage chapter, the guide argues that the more integrations a startup offers, the more surface area a customer has to construct workflows that rely on the product. Those workflows are what create workflow lock-in, the guide's term for a product becoming harder to leave.

On the practical side, the Playbook says Claude Code helps you quickly spin up native integrations with the systems your target users depend on. It names data pipelines and project management tools as examples, along with other systems those users rely on.